To enable the context editing beta on a Claude API request from the Anthropic Python SDK, create the message through the client's `beta` property and include the matching beta header value in `betas`. For context editing, that value is `context-management-2025-06-27`. The call shown sends one user message to `claude-opus-5-6` with `max_tokens` set to 1024.

```python
from anthropic import Anthropic

client = Anthropic()
response = client.beta.messages.create(
    model="claude-opus-5-6",
    max_tokens=1024,
    messages=[{"role": "user", "content": "Hello, Claude"}],
    betas=["context-management-2025-06-27"],
)
```